**Totaling a call that was cleared twice**

Kenji's translation tool works through three contracts in one sitting and starts a fresh conversation before the second and the third. He wants one estimated cost for the whole sitting, but the final number seems to cover only the last contract.

The tool uses streaming input mode in the Claude Agent SDK, so one `query()` call emits a result message per turn, and each `/clear` restarts the running `total_cost_usd`. The last result before a `/clear` holds the total for the turns since the previous reset. Kenji adds each of those to the call's final result.

If the results just before the two clears read $0.40 and $0.25, and the final result reads $0.15, the call's estimate is $0.80. He ignores every other result, including each `/clear` turn's own, because a later result supersedes it. The sum is still a client-side estimate, unsuitable for billing customers.